**Q: I run operations at a fund administrator. I heard that Morgan Stanley Fund Services is putting Claude into NAV work and tax as well as reconciliations. True?**

That matches what Anthropic reported on December 18, 2026. Morgan Stanley Fund Services (MSFS), which handles back-office operations for hedge funds, was then embedding agents powered by Claude Opus 5.5 across five areas: daily reconciliations, monthly net asset value (NAV) processes, investor servicing, financial reporting, and tax. The work was described as in progress at that date. Morgan Stanley professionals remain accountable for oversight, controls, and outcomes where the agents are used.